**Does the fallback credit beta header belong only on the retry, or on the first call too?**

Anthropic's recovery pattern for the Python SDK puts it on both. The original request and every retry go through `client.beta.messages.create` with `betas=["fallback-credit-2026-07-01"]` and `cache_control={"type": "ephemeral"}`. Fallback credit is the beta that bills a retry on another model at cache read prices (these vary by model) when it sends the refusal's token. A shared helper keeps the calls consistent:

```python
def send(model, messages, token=None):
    return client.beta.messages.create(
        model=model,
        max_tokens=1024,
        cache_control={"type": "ephemeral"},
        messages=messages,
        fallback_credit_token=token or anthropic.omit,
        betas=["fallback-credit-2026-07-01"],
    )
```

The expression `token or anthropic.omit` is what lets this one function serve calls with a token and calls without one.